PHI stands for protected health information, a category that takes in any individually identifiable health information. On the Claude API it typically turns up in three places. The first is message content, which means both your prompts and Claude's responses. The second is attached files, such as images and PDFs. The third is the file names or metadata associated with message content. HIPAA readiness is Anthropic's arrangement for organizations that handle this kind of data.